Section 8.1, Efficacy Assessments, in Anthropic's clinical-trial-protocol skill tells Claude what to write about the primary endpoint. Claude describes the measurement procedure and the instrument or scale, giving its name, range and clinically meaningful difference, plus a validation reference if the scale is validated. It also covers timing per the Schedule of Activities, standardization procedures, data collection (source documents and entry in the electronic Case Report Form, or eCRF) and who performs the assessment: a trained investigator, blinded assessor, central reader or participant self-report. Each of 2-5 secondary endpoints receives similar detail.